**OAuth bearer tokens as vault credentials for hosted MCP servers**

OAuth bearer tokens are what hosted MCP (Model Context Protocol) servers, including `mcp.notion.com` and `mcp.linear.app`, typically require. The API key that a service issues for its own REST API belongs to a different auth system and is typically not what the MCP server asks for. In Claude Managed Agents, the credential for an MCP server lives in a vault, Anthropic's managed credential store, so the vault credential for such a hosted server typically has to be an OAuth bearer token.